**I assumed the gateway handles project and region once the Claude Office add-in uses `gcp_base_url`. Which Vertex AI settings can I remove?**

None of them. Routing a Vertex AI direct connection through your own gateway doesn't replace the existing manifest parameters. `gcp_project_id` (your Google Cloud project ID), `google_client_id` and `google_client_secret` all stay required, and users continue to sign in with Google.

`gcp_region` keeps its job as well. It supplies the region that appears in the request path, in the `locations/<region>` segment, and its value is either a Vertex AI region or `global`. You add `gcp_base_url`, for example `https://ai-gateway.example.com/vertex/v1`, alongside these settings.